`behavesAs` is a string attribute of an `inferenceModels` entry in Claude Desktop on 3P. It names the Claude model behind an ID that the app cannot identify, such as a gateway alias, and the ID then gets that model's effort levels and limits.

```json
[{"name": "acme-default", "behavesAs": "claude-sonnet-5"}]
```

Region prefixes, dates and upper case are accepted. A family name without `claude-`, such as `sonnet-5`, is ignored, and the model picker also ignores a model that Claude Desktop does not know.